On legacy browsers, starting a screen share with the Zoom Video SDK for Web may require a Chrome extension. The example in the partner-built Zoom plugin recognizes this case when `startShareScreen` fails with an error meeting two conditions: `error.type` equals `'INVALID_OPERATION'`, and `error.reason` contains the text `'extension'`. The address for installing the extension is then read from `error.extensionUrl`.

```javascript
if (error.type === 'INVALID_OPERATION' && error.reason?.includes('extension')) {
  // Chrome extension required (legacy browsers)
  console.log('Install extension from:', error.extensionUrl);
}
```